Two jobs in a Claude Managed Agents (beta) event loop fall to your own C# code: judging paused tool calls and executing custom tools. Both need to know which tool the agent wants and with what arguments, so both accept the name as a string and the input as an `IReadOnlyDictionary<string, JsonElement>`, taken from `call.Name` and `call.Input`. Typical names are `Approve` and `RunCustomTool`. An approval function must never allow everything, so this placeholder denies.

```csharp
bool Approve(string name, IReadOnlyDictionary<string, JsonElement> input) => false; // nobody watching: deny
string RunCustomTool(string name, IReadOnlyDictionary<string, JsonElement> input) =>
    throw new InvalidOperationException($"No tool named {name}"); // replace with your tools
```